**Q: I pushed a new branch to GitHub and typed `/steward` in Claude Code, expecting it to create the pull request and follow it. Nothing started. Why?**

`/steward` doesn't open pull requests. It starts a watch, Claude's ongoing work on a pull request, on one that's already open. On GitHub, a branch with no pull request therefore gets no watch. Type `/ship` in that case, since it's the command that opens a pull request.

Check your checkout too. A watch also doesn't start when the pull request's branch isn't checked out in the current Claude Code session. If you've moved to another branch, check out the pull request's branch and then type `/steward`.